**Q:** Our law firm runs Claude Enterprise and allocates costs by client-matter number. Are the project reports in the Usage and Cost Analytics API meant for that, or would we be bending them?

**A:** That is an intended use. Reports by claude.ai project and project tag (a key-and-value label on a project) are in beta, and they fit four needs:

- Charging project work back to a cost center, a client-matter number, or another code
- Finding out which projects cost the most
- Getting the numbers for only one project or one code
- Loading each project's usage and cost into your own systems

Yours is the first. Put the matter number on each project as a tag value and group the report by that tag. Usage outside a project has no tag value in these reports.